Don't treat the enforcement fields as a complete record when user profiles live on Claude Platform on AWS, since restrictions and bans aren't always reported in them. Creating and managing those profiles, which identify end customers for request attribution, takes three things. Your calls target the platform's own base URL, they authenticate the way the platform does, and they come from a principal that holds the user profile IAM actions.